**Finding out which shared chat projects see activity**

Every quarter, Ingrid, an operations manager at a marketing agency, sends a survey asking staff which of their chat projects they still use. Few people answer, so she asks a developer to get the figures from the system instead.

The developer can use the organization analytics in the Anthropic TypeScript SDK. Analytics for chat app projects sit three levels below `analytics`, under `apps`, then `chat`, then `projects`. The full call is `client.organization.analytics.apps.chat.projects.list({ ...params })`. It sends GET /v1/organizations/analytics/apps/chat/projects, a path that mirrors the same nesting, and returns `AnalyticsProjectActivitiesPageCursor`, a page of project activity records. The method takes a params object as its only argument.

```ts
// client is the Anthropic SDK client; params holds the request parameters
const projects = await client.organization.analytics.apps.chat.projects.list({ ...params });
// projects: AnalyticsProjectActivitiesPageCursor
```